# How to deliver the Sentry triage report to Slack

This procedure applies to the Sentry triage quickstart (`managed-agents/sentry` in anthropics/claude-quickstarts), a Claude Managed Agent that runs on a cron schedule and summarizes recent Sentry issues. The agent writes `TRIAGE_REPORT.md` to `/mnt/session/outputs/`, so after a scheduled run the report sits among the files of that session, which is the single run of the agent that the schedule started. Nothing sends it to your inbox. The quickstart's production notes describe how to add delivery.

1. **Find the webhook pattern.** Look at the sibling `../slack` Managed Agents quickstart, which the notes name as the place that has the webhook pattern.
2. **Register a webhook for `session.status_idled`.** This event is the trigger for delivery.
3. **Download the report.** File indexing can lag 1-3 seconds after the session goes idle, which is why the quickstart's `run_now.py` retries an empty file list a few times before giving up.
4. **Post the report to Slack.**
5. **Add a second event to the same webhook.** Subscribe to `vault_credential.refresh_failed` as well. The agent reaches Sentry with an OAuth credential kept in a vault and refreshed by Anthropic. With this subscription you learn that the grant has lapsed before the next morning's scheduled run fails.

The webhook ends up subscribed to these two events:

```
session.status_idled
vault_credential.refresh_failed
```

The first leads to the report being posted, and the second warns you about the Sentry credential.